**Which AWS credentials does the `ant` CLI use on Amazon Bedrock? My requests don't seem to be signed with my IAM role.**

Check whether `AWS_BEARER_TOKEN_BEDROCK` is set. When it is, `ant`, the Claude Platform CLI, stops signing Bedrock requests and sends that variable's value as a bearer token. Unset it to go back to signing with AWS credentials:

```sh
unset AWS_BEARER_TOKEN_BEDROCK
export ANTHROPIC_BEDROCK_REGION=us-east-1
ant beta:bedrock:agents list
```

Without the bearer token, the CLI uses whatever the AWS default credential chain finds. That includes a profile named by `AWS_PROFILE`, keys in the environment and an IAM role. All of this applies only after Bedrock is selected through `ANTHROPIC_BEDROCK_REGION` or `--bedrock-region`, and only when no higher-precedence credentials, such as `ANTHROPIC_API_KEY`, are set.